**Q: Two small Claude Code puzzles. Why does a PR from my web session have a session link on it? And can I use a proper editor when I pick "Other" on one of Claude's questions?**

Both trace back to Claude Code 2.1.9, released January 16, 2026.

The link is session URL attribution. That version added it to commits and PRs created from web sessions, so the commit or pull request carries the URL of the session it came from.

For the second puzzle, those questions come from AskUserQuestion, which has an "Other" input field. Version 2.1.9 added external editor support to that field: press Ctrl+G there to write your answer in your external editor.